# How the initiating-coverage Skill Turns Four Work Products into One Report

An initiation report is the first research report written on a company. In the initiating-coverage skill from Anthropic's anthropics/financial-services repository, the fifth task, Report Assembly, writes and assembles that report as a DOCX file. It draws on what the four earlier tasks delivered: a company research document of 6-8K words (Task 1), an Excel financial model with all 6 tabs (Task 2), a valuation analysis carrying a price target and recommendation (Task 3), and a zip file of 25-35 PNG/JPG charts with a chart index (Task 4).

Each kind of file has an assigned tool. After loading the detailed instructions in `references/task5-report-assembly.md`, Claude is to open the Task 1 and Task 3 markdown files with the Read tool, pull the Task 2 and Task 3 Excel data with its built-in XLSX skill, and create the Word document with its built-in DOCX skill. The skill calls for actual file operations and excludes Python libraries.

The inputs are also treated differently. The Company 101 sections from Task 1, which run 6-8K words, are copied verbatim. Every financial table from Tasks 2 and 3 is extracted, and every Task 4 chart is inserted. Two parts have their own length targets: projection assumptions take 2,000-3,000 words with product-by-product detail, and scenarios take 1,500-2,000 words with specific Bull, Base and Bear parameters.

Layout follows the skill's view that good equity research reports are dense with text and heavily illustrated, at 60-80% page coverage and 1+ chart per page. Charts are spread through the text every 200-300 words.